**How to Organize the People Behind a Retail AI Program**

These steps draw on Anthropic's Enterprise AI Transformation Guide for Retail.

1. **Map whose support you need.** The guide lists executive leadership (CEO, CFO, COO), merchandising and product leadership, marketing leadership, store operations leadership, technology leadership (CIO, CTO, Chief Digital Officer), supply chain and logistics, customer service leadership, department heads in key pilot areas, and frontline staff. It says the success or failure of AI tools will ultimately be determined by that frontline: store associates, customer service representatives, category managers and digital marketers.

2. **Listen deeply.** The most successful transformations, the guide argues, begin with deep listening rather than technology evangelism. Ask teams about their biggest frustrations and which processes feel broken. Starting there builds trust and ensures the strategy addresses real needs. Category managers become advocates when AI targets the manual spreadsheet work keeping them from strategic assortment planning. Service representatives champion tools that handle repetitive order status inquiries and let them focus on complex issues.

3. **Assemble a steering committee.** Include the CEO or another C-suite sponsor to remove organizational obstacles, functional leaders who understand operational realities, technology executives who grasp implementation requirements, finance representatives to track return on investment (ROI) and manage budgets, and legal or compliance leaders to establish governance frameworks.

4. **Identify change champions at every level.** Draw them from respected managers who influence their peers, technical experts who understand legacy systems as well as AI capabilities, early adopters enthusiastic about innovation, and skeptics whose questions reveal legitimate implementation concerns.

5. **Equip the champions.** Give them additional training, direct access to leadership, and recognition that elevates their status and makes their advocacy visible across the organization.